Suppose an eval-driven search for lower cost in a Claude-powered app is tuning a generated wiki or a built index instead of a fixed prompt. Two builds from identical inputs can differ, so a score change after an edit might come from the rebuild alone. To separate the two, the team first regenerates the artifact without altering anything and measures how much the builds vary, and only then evaluates edits. This step is the no-change rebuild control, and the quantity it yields is build variance.